Staring at a blank configuration, a developer for a community orchestra can't decide whether to pick tools, a model or a sandbox first. All she knows is that musicians keep asking for updated seating charts.

Onboarding for Claude Managed Agents, Anthropic's hosted agent product, begins before any of those choices. The first step, in the interview run by `/claude-api managed-agents-onboard`, is to describe the task: what the agent should do and what kicks it off, whether a person, an event or a schedule. She might answer, "Rebuild the seating chart whenever the librarian asks," which names both the job and a person as the trigger.

Nothing is configured until she has answered in full. The agent config (tools, skills, model, system prompt) is then drafted from her description and presented as a proposal to react to. The environment, meaning the sandbox, comes next, followed by a live test session.